Cutting down manual review in an LLM vulnerability scan depends on removing as many non-exploitable findings as possible before people see them. One way is to set the checking agent against the finder: tell it to treat each report as a false positive, look for why the report fails, and apply explicit criteria before accepting anything as a true positive. The approach carries the most weight when a finding arrives without a proof of concept. Anthropic advises this adversarial prompt for the verification agent in its May 2026 guide, "Using LLMs to secure source code."